Out of habit, a site reliability engineer checks a new service by hitting its port directly. He runs `curl https://<proxy>:8080` against the proxy that links Claude to his internal tools, gets `wrong version number`, and suspects a broken certificate.

The failure is expected, according to the `/create-docker-mcp-tunnel` command in the mcp-tunnels plugin. The listener of mcp-proxy, Anthropic's MCP tunnel proxy, is plaintext WebSocket, and TLS runs inside the WebSocket stream rather than around it.

The command says not to curl the proxy directly and to verify the tunnel through a Managed Agent or the Messages API. In the Claude Console, he creates an agent, chooses **+ MCP Server**, selects the tunnel and enters the subdomain and path. With the Messages API, he lists the server's URL, `https://<subdomain>.<tunnel-domain>/<path>`, in `mcp_servers`, using an API key for the tunnel's workspace.